**Question:** I want my assistant to keep notes from one conversation and look them up in a later one. A colleague said Claude has a beta thing for that?

**Answer:** Your colleague means the memory tool, which enables Claude to store information and consult it across conversations. That matches your case of saving notes in one session and reading them in another.

The beta detail needs an update, though. The memory tool did launch in beta, on September 29, 2025, but since February 17, 2026, it has required no beta header. Examples written between those two dates may add a beta header for the memory tool, and you can leave it out of new Claude API requests unless another feature you use needs one.